Someone who wants to ask about blockchain data and reach an analysis within a single Claude conversation can turn to a connector in the Claude marketplace meant for querying and analyzing such data. Its listing describes the aim as going "from question to analysis in one conversation." That connector is Allium, and it brings blockchain queries and analysis into Claude.